**Python SDK beginner here. I have a weather tool working, and now I want calendar tools from an MCP server to appear after the user's question. What goes where?**

Call `client.beta.messages.create`, since adding an MCP connector server mid-conversation is in beta. Your `get_weather` tool remains in `tools`, the server's URL and token go in `mcp_servers`, and a system message with an `mcp_toolset` `tool_addition` follows the user turn:

```python
client = anthropic.Anthropic()

response = client.beta.messages.create(
    model="claude-opus-5-6",
    max_tokens=1024,
    betas=["inline-tools-2026-09-15", "mcp-client-2026-09-15"],
    mcp_servers=[
        {
            "type": "url",
            "url": "https://mcp.example.com/calendar",
            "name": "calendar",
            "authorization_token": "YOUR_TOKEN",
        },
    ],
    tools=[
        {
            "name": "get_weather",
            "description": "Get the current weather for a location.",
            "input_schema": {
                "type": "object",
                "properties": {
                    "location": {"type": "string", "description": "City name"},
                },
                "required": ["location"],
            },
        },
    ],
    messages=[
        {"role": "user", "content": "Do I have any meetings on Friday?"},
        {
            "role": "system",
            "content": [
                {
                    "type": "tool_addition",
                    "tool": {
                        "type": "tool_definition",
                        "definition": {
                            "type": "mcp_toolset",
                            "mcp_server_name": "calendar",
                        },
                    },
                },
            ],
        },
    ],
)
```

The value of `mcp_server_name` is the `name` from `mcp_servers`. Send just one `mcp-client` header, and check that your platform accepts it.